**Q: Mixed currencies in the claude-for-manufacturing bid comparison: no conversion, right?**

Right. The supplier-bid contract in Anthropic's claude-for-manufacturing plugin tells the `supplier-quote-request` skill to convert nothing when a bid's `currency` field is null or when two currencies appear across the bids. Every bid is left in the currency its supplier stated. Ranking is affected as well: bids in different currencies, or with no currency stated, are not ranked against one another. In the contract's worked example, Example Finishing's bid carries `currency: USD` while Example Metalworks' bid carries `currency: null`, so under this rule those two would not be ranked against each other.